# Two `zoomCampaignSdk:ready` handlers compared

The Virtual Agent web examples in the partner-built Zoom plugin (GitHub repository anthropics/knowledge-work-plugins) contain two handlers for the same event, `zoomCampaignSdk:ready`. Each is registered with `window.addEventListener`, and each works with the SDK object `window.zoomCampaignSdk`, but they make different calls.

The handler in the Campaign-First Pattern is an ordinary arrow function:

```javascript
window.addEventListener('zoomCampaignSdk:ready', () => {
  window.zoomCampaignSdk.show();
  window.zoomCampaignSdk.on('engagement_started', () => {
    console.log('engagement started');
  });
});
```

The handler in the Runtime User Context Refresh example is async and follows a configuration object:

```javascript
window.zoomCampaignSdkConfig = {
  env: 'us01',
  apikey: 'YOUR_API_KEY',
  firstName: 'Ada',
  email: 'ada@example.com'
};

window.addEventListener('zoomCampaignSdk:ready', async () => {
  if (window.zoomCampaignSdk.waitForReady) {
    await window.zoomCampaignSdk.waitForReady();
  }
  window.zoomCampaignSdk.updateUserContext();
});
```

| | Campaign-First | Runtime User Context Refresh |
|---|---|---|
| Function type | Not async | `async` |
| First step | Calls `show()` | Checks whether `waitForReady` exists |
| Waiting | None inside the handler | Awaits `waitForReady()` only if the method is present |
| Last step | Subscribes to `engagement_started` with `on` | Calls `updateUserContext()` |

Order is fixed in both examples. In the first, `show()` comes before the `engagement_started` subscription, whose callback logs a message. In the second, the conditional wait comes before `updateUserContext()`, which is called with no arguments and runs whether or not `waitForReady` was found.

Only the second example sets `window.zoomCampaignSdkConfig`. That object holds four fields: `env` with the value `'us01'`, `apikey`, `firstName` and `email`. The name Ada and the address `ada@example.com` are sample data.